A freelance science writer keeps a spreadsheet of the software she is considering, with one column for what each item contains and another for where it runs. She has reached a plugin she found in the Claude marketplace on claude.com, ToolUniverse, and needs to fill in both cells.

The "What's included" part of the ToolUniverse listing supplies them. It shows a connector, and marks it "Runs on your computer." The plugin therefore includes a connector, and the place where that connector runs is the user's own machine.

In the first column she writes "Connector." In the second she writes "my computer," since in her case the user would be her. She copies both from the listing at https://claude.com/marketplace/plugins/tooluniverse.